An interior design app cleans up Claude's replies before storing them, stripping everything except text. When a room plan stops midway with `stop_reason: "pause_turn"`, the developer wonders what to send back to get it moving.

The app uses the advisor tool (beta, Messages API), through which an executor model consults a stronger advisor model. A paused reply may hold the advisor's `server_tool_use` block with no result yet, and that block must survive in the appended assistant message. No user message or `tool_result` block is needed. The API runs the waiting call and continues the executor's turn, which can pause again, so a Python loop fits. Requests that enable Resumable Messages (beta) continue with a resumption token instead.

```python
while response.stop_reason == "pause_turn":
    messages.append({"role": "assistant", "content": response.content})
    response = client.beta.messages.create(
        model="claude-sonnet-5",
        max_tokens=16000,
        betas=["advisor-tool-2026-03-01"],
        tools=tools,  # still includes the advisor tool
        messages=messages,
    )
```